To find out whether a Claude Enterprise rollout is spreading or has stalled in a few groups, an admin needs figures on how members really use Claude, and then compares those figures with the objective written for the rollout. The figures come from Claude Enterprise's analytics tools, of which there are three: the dashboard, Analytics chat, and the Analytics API.